**Exercise: diagnose three failed Claude Admin API requests from a log**

An admin in a Claude Console organization ran some member changes. These requests are *sensitive actions*, meant to be sent with an access token that has the `org:admin` scope. The log's last column shows `error.details.error_code` from each response.

```
A  POST   /v1/organizations/invites          403  api_key_sensitive_actions_disabled
B  DELETE /v1/organizations/users/{user_id}  400  cannot_remove_last_rbac_role
C  POST   /v1/organizations/users/{user_id}  400  (no code)
```

The admin says an access token was available throughout, and that request C targeted another admin. Explain each line before reading on.

**Line A.** The 403 and its code mean the request carried an API key. Having a token does not rule that out: if `ANTHROPIC_API_KEY` is set alongside it, both the SDK and the `ant` CLI pick the key. Running `unset ANTHROPIC_API_KEY` lets the token go out instead.

**Line B.** This code means the removal would have left the organization with no admin. The fix is a matter of order: give someone else the admin role, then retry. Taking the admin role from the only admin fails the same way.

**Line C.** A 400 without a code on a request about an admin points first to the credential and the sending address. A token from signing in with the `ant` CLI works only for an admin and, when IP allowlisting is on, only from a listed address. A federation rule's token cannot manage admins, and an API key can only under the exception for API keys; a personal or service account key also needs a linked account that is an admin. If those conditions are met, the organization might not support managing admins through the API, and the next step is to try the change in the Claude Console.